# Questions and Answers: Trust in Prosper Global's Use of Claude for CARM

Prosper Global, a global humanitarian organization, has piloted Claude in CARM (Community Accountability Reporting Mechanism), the channel through which communities raise questions and complaints. The answers draw on remarks by Nayid Orozco, its AI Solutions and Delivery Manager.

**Why does it matter how a report is graded?**
Orozco said that a serious report left unread in a queue, or logged as routine when it should have been escalated, fails a person who took a risk to speak up and may leave a protection issue unaddressed. He called speed and correct severity grading "the difference between a mechanism that protects people and one that just collects forms."

**Was speed the main criterion for choosing a provider?**
No. For triage that could touch safeguarding, the opening questions were about "data, responsibility and control." Prosper Global wanted a provider that would not train on its data, kept inputs for as short a time as possible, and held real certifications. Orozco credited Anthropic's commercial terms and its ISO 27001, ISO 42001, and SOC 2 certifications with making the conversation possible at all.

**Claude disagreed with human graders on some test cases. Why did the team continue?**
In a test of 20 real cases, some disagreements reflected ambiguity in the rubric, and a few sent the team back to check the original human grade. Orozco said the divergences were "explainable and instructive, not random," and that the test doubled as an audit of the team's own consistency.

**Who decides the final grade?**
A trained staff member does, after reviewing Claude's translation, tags, and first-pass grade against the original report. "Communities can trust the process because accountability still rests with a person, not a model," Orozco said.